**Lab notebook: tuning effort for a ticket-routing workload on the Claude API**

Setup: a Claude model running adaptive thinking, in which Claude reasons in `thinking` blocks before some answers. Effort is the setting under test.

**Entry 1.** Costs rose after last week's model switch. The prescribed fix is lower effort, and the measurement is `usage.output_tokens_details.thinking_tokens`, compared before and after. I'm logging it for every request.

**Entry 2.** Many simple tickets show no thinking block. This is expected: adaptive thinking lets Claude skip reasoning for requests that it can answer straight away, which is the likeliest explanation for an absent block. For tickets that did need more reasoning, effort goes up. A test can't assert that a block exists, because no level of effort guarantees one.

**Entry 3.** Two answers stopped with `stop_reason` `max_tokens`. The first ticket was trivial, so the reasoning wasn't needed and effort comes down. The second was hard, and thinking used the whole limit. For that situation, Resumable Messages allows Claude to continue the same line of reasoning in another request.

**Entry 4.** I tried varying top-level effort from one turn to the next inside a conversation, and cache hits fell. Top-level effort and `thinking.type` both belong to the prompt that gets cached, so altering either can stop cached content from matching.

**Entry 5.** New protocol: `thinking.type` and top-level effort are fixed at the start of each conversation and left alone. Adjustments partway through use per-message effort, which changes effort while keeping the cache.